**Edge case: Claude's response has `wait` next to an MCP connector call that has no result yet. A background job is running. Sit on the wait or answer it?**

Answer it without holding. With async tools on the Claude API (supported models only), holding means leaving the `wait` call unanswered for a while, and it fits only when an async call is running and the response calls nothing else. One message answers all of a response's calls, so a hold would delay the other tool's first result. MCP connector calls and server tool calls with no result count as other tools.

When a hold is appropriate, end it at the earliest of three events: a running call has a result to send, the user sends a message, or the time limit passes.